**Preapproved documentation domains in Claude Code**

Preapproved documentation domains are a built-in set of sites for which Claude Code skips the WebFetch permission prompt. The prompt is also skipped in `auto` and `bypassPermissions` modes. If you want to be asked anyway, add an `ask` rule for the domain, such as `WebFetch(domain:example.com)`. The preapproved set applies to WebFetch and isn't inherited by sandboxed Bash commands.